Renata leads a small web team and turned on Bash sandboxing in Claude Code, the feature that limits where Claude's shell commands can write and which hosts they can reach. She assumed every shell command now ran under those limits, until she noticed a colleague's Docker commands working without any restriction.

Turning on Bash sandboxing doesn't put every command inside the sandbox. Some commands can run outside it, and when they do, no sandbox limits apply to them. One example is any command matched by a pattern in the `sandbox.excludedCommands` setting, which is what her colleague had added to `~/.claude/settings.json`.

To see what escapes the sandbox on her own machine, Renata opens `~/.claude/settings.json` and reads the `excludedCommands` list under `sandbox`. Commands run through those patterns are governed by her permission rules and permission mode, not by the sandbox's folder and host limits.